`migration/cost-log.tsv` is the cost log in the Claude Code Migration Kit. The translation kickoff prompt tells Claude to append one timestamped line for the step, creating the file if absent with this header, where `\t` marks a tab:

```
step\ttimestamp\twall_clock_min\ttokens\tsubagents\tmodel
```

Rows are plain tab-separated values with no `key=` prefixes. Claude enters real values where they are available and `unknown` where they are not.